Many hours of expert labor can go into interpreting a single genetic variant, and one patient may have several variants to examine. A small group of specialists does this by assembling evidence from databases, clinical registries, published literature and computational predictions. That interpretation step, rather than reading the 3 billion letters of DNA, which has become straightforward, is the bottleneck in rare disease diagnosis and does not scale, according to Professor Daniel MacArthur of the Centre for Population Genomics, speaking in Anthropic's customer Q&A on the Garvan Institute.